An on-call engineer at a food delivery company plans to page the team whenever the bucket that receives Claude inference data breaks. He notices a boolean named `healthy` on the bucket's record and considers wiring the alert to it.

That flag isn't suitable for alerting. In the Claude API's External Storage beta (`anthropic-beta: efs-2026-10-01`), the statuses `available`, `active` and `draining` include two fields: `healthy`, which says whether the bucket passed its latest recorded check, and `last_checked_at`, which gives the time of that check in RFC 3339.

```json
{
  "status": {
    "type": "active",
    "healthy": true,
    "last_checked_at": "2024-10-30T23:58:27.427722Z"
  }
}
```

This status says only that the check at that timestamp passed. `healthy` can stay `true` after the bucket stops working, so it shouldn't be used for monitoring. He can display the two fields together as a record of the last check, and base the alert on something else.